A second-year law student in a housing clinic notices she has typed nearly the same "your appointment is Tuesday at 2pm" letter every week this semester, and she wants that time back for her cases. The `client-letter` skill was written for this. It is part of the legal-clinic plugin, "Claude for Law School Clinics", in Anthropic's GitHub repository anthropics/claude-for-legal. It produces routine client correspondence from templates: appointment confirmations, document requests ("please bring your lease") and brief updates ("we filed your answer"). Its stated purpose is that students aren't typing the same letter every week. The limit is firm: the skill covers routine correspondence only and is not for substantive advice. She can use it for the Tuesday confirmation, but not for a letter advising the client on the merits of the case.